About 10 minutes is what a Claude Enterprise organization with 1,000 members should expect for a full on-demand resync, at a rate of roughly one minute for every 100 members. During that time the complete set of members and groups is read again from WorkOS, which links the identity provider to the organization, to produce a current baseline. This operation is the manual SCIM sync.